A theater's lighting-console agent ran fine until its developer added a method for holding a key down. Now the program stops with a configuration error as soon as the driver object is created.

The error is deliberate. In Claude's Python and TypeScript SDKs, `BetaAbstractComputerToolset20260801` is the beta base class for the computer use tool, and its constructor checks for three keyboard tools: `type`, `key`, and `hold_key`. Implementing any one of them triggers the check. So does overriding `execute`, which counts as implementing all three.

There are two ways out. One is to turn those tools off with `configs`. The other is to pass a `confirm` callable, which suits this agent because it needs the keyboard. In Python, with `MyDesktop` as the subclass and `ask_user()` as your own function that asks a person:

```python
desktop = MyDesktop(
    display,
    confirm=lambda context: ask_user(f'Allow the "{context.member}" tool?'),
)
```